**Q: Any numbers on time saved in the IRC's Claude pilot?**

Yes, and they come from pilot feedback surveys. In the International Rescue Committee (IRC) pilot of Claude Enterprise, which produced offline dashboards for health facility data, every health and measurement respondent reported working more efficiently. Half of the surveyed users were saving four or more hours per month, and another 30% were saving two to three hours. These figures describe what surveyed pilot users reported, as published in Anthropic's customer case study on the IRC.